Before writing the outbound half of a client for a home renovation estimator, a developer asks what the app can actually send to the agent.

Claude Managed Agents, in beta, defines six user event types:

- `user.message` carries text, image, or document content, such as a kitchen photo.
- `user.interrupt` stops the agent while it runs and ends no workflow run.
- `user.custom_tool_result` responds to a custom tool call.
- `user.tool_confirmation` approves or denies a tool call when a permission policy requires confirmation.
- `user.define_outcome` sets an outcome for the agent to work toward.
- `user.tool_result` supplies `agent_toolset` results, for sessions with `self_hosted` environments only.

One content rule affects any code that forwards earlier agent output. A user event must not include a `{"type": "redacted"}` block, the placeholder for content withheld by Anthropic model policy. The API rejects such an event with a 400 error.